**Keeping thinking valid while tools vary**

An agent on Claude Fable 5.1 may need different tools at different stages without losing its earlier reasoning. Each tool's wording should be fixed once and sent unchanged until the conversation ends. When the available tools must change, they are introduced or withdrawn by reference, in place of inserting or deleting plain definitions. These two habits satisfy the Claude API's preserved-thinking prefix check, which compares full tool definitions, and they prevent the breaks reported as `tool_schema_changed` and `tool_set_changed`.